**Q: Newbie question: the Python example I got for Claude Models on Google Cloud (Anthropic managed) has no URL and no region anywhere. Is something missing?**

Nothing is missing. The SDK client assembles the endpoint from three values: a project ID, a workspace ID and a location. Never type the endpoint yourself in SDK code. You supply the first two:

```python
from anthropic import AnthropicGoogleCloud

client = AnthropicGoogleCloud(project="my-project", workspace_id="wrkspc_...")
```

They can also come from `ANTHROPIC_GOOGLE_CLOUD_PROJECT` and `ANTHROPIC_GOOGLE_CLOUD_WORKSPACE_ID`, in which case `AnthropicGoogleCloud()` takes no arguments. The location has a variable, `ANTHROPIC_GOOGLE_CLOUD_LOCATION`, but its default is `global` and you should leave it at that value. The client is in beta and installs with `pip install -U "anthropic[google_cloud]"`.